**Platform support for brokered sign-in**

Brokered sign-in in Claude Desktop on 3P, which runs a Microsoft Entra ID login through the operating system's native identity broker, is available on Windows and macOS only. Windows supplies the broker as Web Account Manager. On macOS it comes from Intune Company Portal with the Microsoft Enterprise SSO plug-in. Linux is excluded because it has no OS identity broker.